**Worked example: a sales chart with the Flourish Connector**

Suppose an analyst has monthly sales figures for four regions and uses the Flourish Connector, a plugin that lets Claude build charts in a Flourish account.

1. **The analyst gives Claude the data and the point.** The connector starts from data plus a description of the insight to highlight or the story to tell. The analyst provides the figures and writes, "Show that the northern region overtook the others in the autumn."

2. **The connector builds the chart.** According to its marketplace listing, it picks a suitable template and prepares the data. It then creates the visualization in the analyst's Flourish account.

3. **An edit link comes back.** The listing names this link as what the user receives once the visualization exists.

4. **The analyst finishes in Flourish.** Final polish and publishing remain under the user's control, and both are done in Flourish.

The connector lists tools in two families. Its list and get tools are `flourish_list_templates`, `flourish_get_template_details`, `flourish_list_visualisations`, `flourish_get_visualisation_data` and `flourish_get_visualisation_settings`. Its create, duplicate and update tools are `flourish_create_visualisation`, `flourish_duplicate_visualisation`, `flourish_update_visualisation_data`, `flourish_update_visualisation_data_bindings` and `flourish_update_visualisation_settings`.